# Worked Example: Logging a Call in the Lightweight CRM

The crm-autopilot skill in Anthropic's Small Business plugin gives owners without a CRM (customer relationship management system) a spreadsheet-style "lightweight CRM." Claude is told to maintain it identically to the skill's HubSpot path, with the same modes, approval gates and rules. Suppose an owner supplies on Thursday the transcript of a customer call held on Tuesday.

**Finding the person.** The skill names one real difference from HubSpot: resolving a contact means matching a row rather than searching an API. The Contacts tab has Name, Company, Email, Phone, Role, First seen (a date), Last contact and Notes. Claude matches on email address first, then on name and company. If two rows could fit, it asks the owner instead of guessing, because a wrongly merged row is harder to unpick in a spreadsheet than in a CRM.

**Writing the record.** Transcripts, along with email and calendar, are what activity is logged from. Claude appends a row to the Activity tab. Date is Tuesday, when the call happened. Type is call, one of email, call, meeting or note. Contact and Deal are filled in, Summary takes three to five lines, and Next step set is yes or no. Earlier rows stay untouched, since the tab is append-only and is what the owner consults when they cannot remember what was agreed.

**Updating other fields.** Last contact and the deal's Last activity update automatically. If the call points to a different stage or value for the deal, Claude proposes the change and never writes either field without approval.

**Afterward.** Claude keeps the queue of deals needing a next step current and drafts a follow-up if the deal goes quiet.